**Q: Since Claude Fable 5 and Claude Fable 5.1 draw on one rate limit, I figure Claude Fable 5.2 joins the same pool. Safe to swap the string and ship?**

The string swap is right, but the assumption about the pool is wrong. Claude Fable 5.1 and Claude Fable 5 do share a rate limit. Claude Fable 5.2 has a separate one, so look up your limits for it before you send production traffic there.

In Python, the name change looks like this:

```python
model = "claude-fable-5"  # Before
model = "claude-fable-5-2"  # After
```

The new name alone doesn't complete the migration. Claude Fable 5.2 also has breaking changes relative to Claude Fable 5; for example, a forced `tool_choice` returns a 400 error.